**The `--rewind-files` flag**

`--rewind-files` is a Claude Code CLI flag that restores files to a checkpoint, given the checkpoint's UUID (the UUID of the user message for a prompt that started a turn). The flag isn't listed in the output of `claude --help`, but the CLI accepts it. Use it together with `-p`, `--resume` and the checkpointing environment variable:

```bash
CLAUDE_CODE_ENABLE_SDK_FILE_CHECKPOINTING=true claude -p --resume <session-id> --rewind-files <checkpoint-uuid>
```